Restricting Claude API federation so that just one cluster or node pool in Google Kubernetes Engine (GKE) qualifies starts with the token: request it with `format=full`, and it includes the `google.compute_engine.project_id`, `google.compute_engine.zone` and `google.compute_engine.instance_name` claims. The Anthropic federation rule then compares such values in a Common Expression Language (CEL) expression, where every claim name is prefixed with `claims.`. An example is `claims.google.compute_engine.project_id == "my-project"`. The place in the rule for that expression is the `condition` matcher.